**Post-incident review: two identity mismatches in an MCP tunnel rollout**

*Context.* A platform team with research preview access to MCP tunnels on Claude Platform installed Anthropic's Helm chart using programmatic access, in which a setup component authenticates to the Tunnels API through Workload Identity Federation (WIF). Authentication failed.

*What was done correctly.* The team registered the cluster's OIDC issuer and pulled the chart defaults:

```bash
helm show values \
  oci://us-docker.pkg.dev/anthropic-public-registry/charts/mcp-tunnel \
  --version 2.1.0 > values.yaml
```

They filled in `api.wif.federationRuleId` with the `fdrl_...` rule ID, `api.wif.organizationId` with their organization ID, and one `gateway.config.routes` entry per upstream MCP server. The rule's scope was `workspace:manage_tunnels`.

*First mismatch: subject.* The rule named `system:serviceaccount:mcp-tunnel:mcp-tunnel-setup`. That subject belongs to a release called `mcp-tunnel` in namespace `mcp-tunnel`, but the team had called its release `tools`. Because the setup ServiceAccount is named by Helm's `fullname` convention, any other release name calls for running `helm template <release> ... | grep -A2 'kind: ServiceAccount'` before the rule is written. The team skipped that check.

*Second mismatch: audience.* The engineer accepted the Claude Console form's suggestion, `https://api.anthropic.com`. The chart defaults to `api.anthropic.com`, without a scheme, and the two strings have to be identical byte for byte.

*Resolution.* The team reinstalled under the release name `mcp-tunnel` and aligned the chart with the rule:

```yaml
api:
  wif:
    federationRuleId: "fdrl_..."
    organizationId: "00000000-0000-0000-0000-000000000000"
    audience: "https://api.anthropic.com"
```

Setting the rule's audience to `api.anthropic.com` and leaving the chart default alone would also have fixed the second mismatch.